An esports tournament organizer is migrating internal services to IPv6-only addresses, and the match-schedule tool server is next on the list. A Claude agent reaches that server through an MCP tunnel on Claude Platform (research preview), so its developer asks whether the move is safe.

It isn't, for this server. The connection from the tunnel's proxy to the upstream MCP server supports only IPv4, so the match-schedule server has to keep an IPv4 address that the proxy can dial. By default that address must also fall in an RFC1918 private range: `10.0.0.0/8`, `172.16.0.0/12`, or `192.168.0.0/16`.

This limit describes one hop, proxy to upstream. The egress range that cloudflared uses for its outbound connection to the tunnel edge belongs to a different hop, and the developer should not read one as a statement about the other.